A game studio runs its trace collector under an internal hostname that works from every office laptop. Traces from its Claude-powered character dialogue service never get there, and the error mentions the address.

The Claude API sends OpenTelemetry spans to a *destination*, a configured OTLP endpoint. Hovering over **Failing** in the Claude Console's **Delivery** column shows the error, and two errors concern the hostname:

- **Invalid address:** the hostname doesn't exist, or it doesn't resolve to a public IP address.
- **Temporary DNS failure:** the DNS lookup itself failed, for example because the hostname's DNS server returned an error.

The studio's internal name fits the first case if it resolves only to a private address, so the collector needs a hostname that resolves to a public IP. In the second case, the DNS server is the place to look. The API retries both failures later, a limited number of times.